**Using `max_tokens: 0` as a cache keep-alive**

`max_tokens: 0` lets an application hold on to the prompt cache while it waits on an async tool call in the Claude Messages API. Take the previous request, meaning the one that Claude answered with the wait call, and send it again with this setting:

```
max_tokens: 0
```

The resend has to happen before the cache expires, since a wait longer than the cache's lifetime loses it. Some requests can't use `max_tokens: 0`, and the rules for pre-warming the cache say which.